**Half the company signs in with claude.ai, half uses Bedrock. How do we cover everyone?**

*We ended up with two API providers for Claude Code after a merger, and I don't want either group running without our policy. Is one setup enough?*

Use two delivery mechanisms together. For the claude.ai users, configure server-managed settings, the policy that Claude Code fetches remotely. Then add a fallback on the devices so that everyone else, including your Amazon Bedrock group, still receives managed policy. The fallback can be file-based (`managed-settings.json`) or OS-level (the macOS plist or the Windows registry policy). This pairing is the recommended setup for any organization that mixes Claude Code providers.